Finding a podcast or an audiobook that fits one's interests can be done from within Claude. A listener looking for spoken audio, rather than songs, can use the same marketplace plugin that handles music recommendations. The plugin in question is Spotify, whose listing on claude.com includes the line "Find podcasts and audiobooks that match your interests."